**If I reuse the same `Anthropic` client object for every call, does the Claude API remember the earlier turns?**

It doesn't. The Claude API is stateless, meaning that a request is answered from what that request contains, and sharing one client instance changes nothing about that. For a multi-turn conversation, your application keeps the history and sends all of it in `messages` every time. The exception is a message thread: if you use one, you don't have to resend the full history.

In TypeScript with `@anthropic-ai/sdk`, a follow-up request therefore repeats the earlier exchange:

```typescript
const response = await client.messages.create({
  model: "claude-opus-5-6",
  max_tokens: 16000,
  messages: [
    { role: "user", content: "My dog is called Biscuit." },
    { role: "assistant", content: "Biscuit is a great name!" },
    { role: "user", content: "What is my dog called?" },
  ],
});
```